**Postmortem: a model swap that reset a Claude API agent's prompt cache**

*What happened.* A team ran an agent on the Claude API that triaged failing builds. To save money, the harness moved the whole conversation to a cheaper model whenever the next step was routine log scanning, then moved it back for diagnosis. Each switch invalidated the prompt cache, the stored request prefix that later turns reuse as long as they begin with the same prefix.

*Cause.* Changing models partway through a session is one of three mid-session changes that break an agent's cache. Editing the system prompt is the second, and adding or removing tools is the third.

*Fix.* The main loop now stays on one model from the first turn to the last. Log scanning is handed to a subagent, a separate agent spawned for that sub-task, which runs the cheaper model. A team building on Managed Agents gets the same arrangement by listing the subagent as an entry in the `multiagent` roster.

*Follow-up actions.*

1. The harness was audited for the other two cache-breaking changes. New instructions now arrive as an appended `role: "system"` message, which works on models that support it, and the system prompt is left alone. Extra tools are discovered through tool search, so the tool list is never edited mid-session.
2. Breakpoint placement was standardized. A breakpoint marks where a cached prefix ends. The agent sets one explicit breakpoint on the static system prefix and relies on top-level automatic caching for the conversation tail. That second half applies only where automatic caching is available.